**Some of our `anthropic_access` events have no leaf index. When is that normal?**

Exactly two situations explain an Access Transparency event (`anthropic_access` or `cmek_preserve`) being served on the Compliance API Activity Feed without `transparency_log_leaf_index`, its position in the transparency log (beta):

1. Your organization is not enrolled in Access Transparency. This covers the time before enrollment and any gap from un-enrollment to re-enrollment.
2. The event was recorded before your organization's log was created. If you enrolled before the transparency log was introduced, your earlier history belongs here.

Compare the event's date with those periods. A missing index is not expected on an event that postdates log creation and falls within an enrolled period.